An engineer building a museum kiosk on Windows needs to sketch, for her team, every step between a stored clip and what remote visitors see in a Zoom session. The Zoom plugin in Anthropic's knowledge-work-plugins repository lays out this video injection flow for the Zoom Video SDK in its "Send Raw Video" example.

The flow starts with a video source, which can be a file, a camera or generated content. That video is converted to YUV420, also called I420. The SDK then calls `IZoomVideoSDKVideoSource::onInitialize()`, and this callback hands the application the sender object. The application passes each frame to `IZoomVideoSDKVideoSender::sendVideoFrame()`, and participants see the custom video. For her kiosk, the clip is the source, so it must be converted to I420 before any frame reaches the sender.